A craft beer distributor's sales-note assistant calls the Claude API directly. Its new parent company uses Microsoft Foundry in one region and Google Cloud in another. The developer worries that the request logging she plans to hook into the SDK will be experimental or missing on those platforms.

The hook is Anthropic SDK middleware, which runs code before the HTTP client sends a request and after it receives the response. Its status is stable on each of these platforms:

- Claude API
- Microsoft Foundry
- Claude Models on Google Cloud (Google managed)
- Claude Models on Google Cloud (Anthropic managed)
- Claude Platform on AWS
- Amazon Bedrock
- Amazon Bedrock (bedrock-runtime)

Her current platform and both destinations are covered, whichever Google Cloud offering the parent company uses. She can write the logging as a middleware function and register it when creating the client.